**I'm trimming Anthropic's autonomy prompt for Claude Fable 5.1. The intro about the user not watching looks like fluff, so can I cut or reword it?**

Keep it exactly as written. Anthropic's autonomy block is a system prompt addition that discourages Claude Fable 5.1 from ending its turn before the work is finished, and it opens like this:

```text
You are operating autonomously. The user is not watching in real time and cannot answer questions mid-task, so asking 'Want me to…?' or 'Shall I…?' will block the work.
```

Far from being fluff, the statement that the user isn't watching accounts for much of what the block achieves. It also spells out the consequence of asking: a permission question stalls the job, because nobody is there to answer it mid-task.